**Keeping a Claude Code proxy working after setup**

Moving to a newer version, rolling back, replacing the key, dealing with the serving certificate authority (CA), running health checks, and reading error messages are tasks that come up once Claude Code self-hosted runners depend on an organization's own proxy. One such message is `the self-hosted agent proxy at`, which appears in the runner's log or the session's error when a session doesn't start because the proxy is stopped. All of this work belongs to updates and troubleshooting for the self-hosted Agent Proxy, a public beta feature.